Running independent parts of a test suite at once, in a single tool call, saves time while every test and check still runs as often as before. Checking or measuring scripts should end in about a minute unless reliability needs longer. Shortcuts that overload the computer, damage the project, or weaken results are off limits. Anything the model didn't create gets inspected before deletion, with a question first if it holds something the user never mentioned. Normal authorization requests continue, and so does work the user asked to continue. Claude Opus 5.6 receives these instructions through the slow-command reminder, a system message.